One platform often runs a quarter behind another, since each marks alternative-investment net asset values on its own schedule. Two differently dated values for one fund therefore indicate lag, and the advisor gets no question about which to pick. Totals and flags count the position a single time using the newest value; the earlier value appears, labeled by platform and date, without affecting any total or flag, the stale as-of flag among them. Gaps of orders of magnitude are never put down to lag and go to the plugin's Magnitude-Conflict Convention. The skill that sets this out is alts-brief, in Anthropic's Claude for Financial Advisors plugin.